During remote repair calls, a field technician often needs to pass a wiring diagram to a customer and get a photo back. The developer of their Linux support tool wants to add this to the video session and asks which classes are involved. File transfer in the Zoom Video SDK for Linux uses three, as the API reference in the partner-built Zoom plugin for Claude lists them.

`IZoomVideoSDKFileTransferBaseInfo` holds the file transfer base info. `IZoomVideoSDKSendFile` is the send file interface, and `IZoomVideoSDKReceiveFile` is the receive file interface. Sending and receiving are separate interfaces, so the developer treats each direction on its own. In the technician's app, the outgoing diagram corresponds to `IZoomVideoSDKSendFile` and the incoming photo to `IZoomVideoSDKReceiveFile`. All three classes appear together under the file transfer category.